**On-call runbook: `429` responses from Claude Managed Agents endpoints**

*Applies to:* services that call Claude Managed Agents (beta, header `anthropic-beta: managed-agents-2026-04-01`).

**1. Confirm the error.** An exceeded limit produces HTTP status `429` and a body in the standard Anthropic API error envelope:

```json
{
  "type": "error",
  "error": {
    "type": "rate_limit_error",
    "message": "..."
  },
  "request_id": "req_..."
}
```

The response also carries a `retry-after` header. Its value is the number of seconds to wait before the next attempt.

**2. Find out who is responsible for retrying.** The Anthropic SDK reads `retry-after` and resends the request by itself, so SDK callers need no code for that step. A service that builds its own HTTP requests has to read the header, wait that many seconds and send again.

**3. Check whether the failing calls touch Environments.** That group is the easiest to exhaust. All Environment operations in the organization draw on a single 60 requests-per-minute (RPM) allowance, and at most 5 may be concurrent. No other Managed Agents group lists a concurrency cap, so a worker pool that runs without trouble against Sessions can be too wide for Environments.

**4. Look at token usage separately.** The per-organization RPM limits count calls to Managed Agents endpoints and are independent of the Messages API token limits. Model inference inside a running session is charged to the organization's standard input and output tokens-per-minute limits (ITPM/OTPM). A low request count shows only that the RPM side has room.

**5. Escalate with the ID.** Include `request_id` when reporting the issue to Anthropic.